**Is it true that Benchling found Claude handled messy scientific files better than the other models it tried?**

That matches what Benchling co-founder Ashu Singhal said, and he was speaking about Claude 3.7 Sonnet specifically. In Anthropic's case study on the biotech R&D platform, he described the testing: "When we tested various models on complex scientific documents, Claude 3.7 Sonnet could understand and extract data from complicated file formats. It handled complex transformations that other models simply couldn't." This is Singhal's report of Benchling's own tests on complex scientific documents.